**Account eligibility and resuming a Claude Code session**

Having used a permission mode earlier doesn't always guarantee that Claude Code restores it. For one mode, your account's current standing matters: Claude Code brings back `auto` on a terminal resume only if the account continues to satisfy the auto mode requirements. This applies when you reopen the saved conversation without `-p`, through `claude --continue` or through `claude --resume` followed by a session ID or a name that points to a single session.